**Which Claude models can I use with Managed Agents session event streaming?**

*We run a mix of older and newer models, so I need exact IDs.*

The beta session event stream in Claude Managed Agents supports twenty models. Grouped by family:

- Fable: `claude-fable-5-2`, `claude-fable-5-1`, `claude-fable-5`
- Mythos: `claude-mythos-5-2`, `claude-mythos-5-1`, `claude-mythos-5`, `claude-mythos-preview`
- Opus: `claude-opus-5-6`, `claude-opus-5-5`, `claude-opus-5`, `claude-opus-4-8`, `claude-opus-4-7`, `claude-opus-4-6`, `claude-opus-4-5-20251101`
- Sonnet: `claude-sonnet-5-6`, `claude-sonnet-5-5`, `claude-sonnet-5`, `claude-sonnet-4-6`
- Haiku: `claude-haiku-5-5`, `claude-haiku-4-5-20251001`

Two of the IDs carry a date suffix, `claude-opus-4-5-20251101` and `claude-haiku-4-5-20251001`, so compare those carefully against your configuration.